How can one short user message lead to heavy token use on the Claude API? It happens when the agent splits the task among parallel subagents, because each subagent holds its own conversation and a single message may start many of them. Anthropic's Python example makes this splitting the default for a whole session under the name orchestration mode. Since usage is multiplied while it is active, it belongs only on tasks whose value warrants the spend.